**Our laptops already have Claude Desktop configured. Can I just tell everyone to sign in to the new Enterprise Admin Console organization, and will their old work still be there?**

Hold off on the sign-in announcement. When devices already have a Claude Desktop configuration, prepare to migrate them before anyone signs in to the Enterprise Admin Console organization, where Anthropic hosts your Claude Desktop 3P configuration. As for the earlier work, Claude Desktop can bring it along, but don't assume that it happens automatically. Whether the app does so by default depends on your inference provider, so find out which behavior applies to yours as part of the migration planning.